**Vim user here. I used to type `/vim` in Claude Code to get my keybindings. Is Vim mode gone?**

Vim editing is still there; the `/vim` command is what went away, removed in Claude Code v2.1.92. You now toggle between the Vim and Normal editing modes through the settings: run `/config` and go to Editor mode.

```
/config
```

The same Editor mode option takes you in both directions, from Normal to Vim and from Vim to Normal. Any tutorial that tells you to type `/vim` describes versions before v2.1.92.